**When I update a Claude API telemetry destination, do I have to resend the whole object so that nothing gets wiped?**

No. `POST /v1/organizations/telemetry_destinations/{destination_id}` does a partial update of the telemetry destination (the OpenTelemetry endpoint that receives your organization's spans). The body accepts `display_name`, `endpoint_url`, `headers`, `state`, `traces` and `workspaces`. You must send at least one of them, and whatever you omit keeps its stored value.

There is one exception. The registered headers, which are sent with every delivery, are removed when the update changes the hostname or port of the endpoint. In that case, leaving `headers` out doesn't preserve them, so send the headers for the new endpoint in the same request.